**Which Go SDK version brings managed agents and advisors**

A Go developer who needs both Anthropic's managed agent support and the beta advisor tool should look for `anthropic-sdk-go` version 1.34.0 or later. That release of the Anthropic Go SDK, from 2026-04-09, is where the advisor tool first appeared, marked as beta. If only the agent capability matters, the starting point is one version earlier: 1.33.0 introduced Claude Managed Agents on 2026-04-08.